Error handlers that catch a failed Claude Code process with `except ProcessError` also receive runs that end in an error result, such as a turn-limit or API error. The Python Agent SDK (`claude-agent-sdk`) reports those runs with `ResultError`, available from version 0.2.140, whose parent class is `ProcessError`. To handle it separately, list it first.

```python
async def main():
    try:
        async for message in query(prompt="Update the changelog"):
            print(message)
    except ResultError as e:
        print("Error result:", e.subtype)
    except ProcessError as e:
        print("Process failure:", e.exit_code)
```